After a month of trial runs, the maker of a tabletop campaign planner notices that every old agent conversation is still there. She had assumed that shutting down the process on her laptop each evening would wipe the day's experiments.

Her planner uses Claude Managed Agents (beta, header `managed-agents-2026-04-01`) with a self-hosted worker, a program on her own machine that claims sessions and runs their tool calls. What she sees is the expected behavior. A Managed Agents session is a stateful resource, and its transcript persists until the developer deletes it. Deletion is the event that ends a transcript's life, so stopping a worker is no substitute.

To clear the clutter, she should make deletion a deliberate step: track which sessions were only trials, then delete those transcripts when she has finished reviewing them. Any transcript that she leaves alone will remain.